**Rank the current Claude models by price**

*Cheapest to priciest, please. And do the cheap ones have smaller limits than Claude Opus 5.5?*

Base prices per million tokens, input / output:

1. Claude Haiku 5.5: from $0.10 / $0.50
2. Claude Sonnet 5.6: $2 / $10
3. Claude Opus 5.6: $4 / $20
4. Claude Fable 5.2: $8 / $40

Note the word "from" on Claude Haiku 5.5: its figures are starting prices. The limits don't shrink as the price drops. Each of the four has a 1M-token context window and a 128K max output on the synchronous Messages API, matching the legacy Claude Opus 5.5. Claude Opus 5.5 itself costs $4 / $20, level with Claude Opus 5.6.